**The `--settings` flag for a hook-free Claude Code run**

`--settings` passes settings to a single Claude Code run, and what it passes takes precedence over project and local settings. Giving it `disableAllHooks` turns hooks off for that run whatever the project's settings say:

```
claude --settings '{"disableAllHooks": true}'
```

Managed hooks are a separate matter. Hooks that an administrator configured through managed policy settings can be disabled only by `disableAllHooks` set at the managed settings level.